**Q: How does an MCP client find out which resource templates a server offers?**

The client sends a `ListResourceTemplatesRequest`, whose method is `resources/templates/list`. A resource template is a description of resources available on the server, with a URI template for constructing resource URIs. In the Model Context Protocol 2026-07-28 schema the request has this shape:

```ts
interface ListResourceTemplatesRequest {
  jsonrpc: "2.0";
  id: RequestId;
  params: PaginatedRequestParams;
  method: "resources/templates/list";
}
```

All four fields are required. That includes `params`, which has the type `PaginatedRequestParams` and is not marked optional, so the client has to send it. The request travels from client to server and asks for the list of resource templates that the server has.